**Q: `session.status_idle` fired in Claude Managed Agents. Finished, or waiting on me?**

A: The status change alone doesn't say. Read the event's `stop_reason` object, which explains why the session stopped and what kind of action is required from you. A session that is blocked on you carries something like this:

```json
{
  "stop_reason": {
    "type": "requires_action",
    "event_ids": ["sevt_123"]
  }
}
```

Branch on `type`. With `requires_action`, the session is blocked on something like a `user.custom_tool_result` or a `user.tool_confirmation`, and the object carries `event_ids` too. Another value, `budget_reached`, means that the session paused at its budget cap and continues only after the budget is raised above the consumed cost or removed.